**Telling Zoom's transcription, streaming and bot products apart**

Ingesting a live media stream from Zoom is the job of `rtms`. Capturing a meeting through a participant bot, or making a raw recording, belongs to Meeting SDK Linux. Transcribing from files or storage is what `scribe` does. Keeping these three roles separate is the purpose of a guardrail written into the Scribe skill of the Zoom plugin for Claude, a partner-built plugin in the anthropics/knowledge-work-plugins repository that helps plan, build and debug Zoom integrations.